A software developer at a small advisory firm disagrees with another commenter about how a meeting-prep workflow should behave. The thread is in anthropics/claude-for-financial-advisors, Anthropic's GitHub repository for the Claude for Financial Advisors plugin, and the other person has just criticized her reasoning. Before replying, she wants to know what tone the project asks for.

Its Code of Conduct names five expected behaviors. Participants are to use welcoming and inclusive language, respect differing viewpoints and experiences, accept constructive criticism gracefully, focus on what is best for the community and the project, and show empathy toward other community members. For her reply, that means treating the other commenter's experience as a viewpoint to respect, taking the constructive part of the criticism gracefully, and arguing from what serves the project and its community rather than from who was right first.